**No key list showing in the Claude Console?**

An administrator who wants to add or verify a customer-managed encryption key (CMEK) on Claude Platform may open the right page and still see no list of keys. The fix is to pick **Organization** from the dropdown at the top of the page. The list to look for is titled **Encryption keys**, and it sits on the Data retention page at `https://platform.claude.com/data-controls/retention#encryption-keys`.